Input trimming on Claude Platform covers four levers, each aimed at a different source of unneeded tokens. Dynamic filtering, part of the web fetch tool, keeps boilerplate out of the pages that get fetched. Image resizing right-sizes vision inputs. Tool search with deferred loading brings in a tool definition only at the point it is needed. Programmatic tool calling has Claude run several tool calls from code, with only the filtered result entering the context.